**Checklist: winding down a self-hosted Managed Agents pilot**

Shutting off your workers (the processes that serve sessions on your infrastructure) is only part of ending a trial of Claude Managed Agents self-hosted sandboxes, a beta feature. Data remains in several places, each with its own owner.

- [ ] **Transcripts.** Sessions are stateful resources, and a transcript persists until you delete it. Delete the ones you no longer want. Don't count on Zero Data Retention (ZDR) for this: Managed Agents is not eligible for ZDR, apart from self-hosted Managed Agents under Legacy ZDR.
- [ ] **Logs and captured output.** Conversation content and tool outputs went through your worker and stayed in your environment. Anthropic cannot see what happened to them after delivery. Keep, redact or delete them as your own policies direct.
- [ ] **Working copies of memory stores.** For every session with an attached store, the worker kept files under `/mnt/memory/` and synced changes back. A worker that finished normally removed its copy. Look for remains from any worker that exited without running its teardown, because clearing them is up to you.
- [ ] **Shared filesystems.** If sessions used a common filesystem, separating them was your responsibility rather than Anthropic's, and so were the permissions on `/mnt/memory/`. Check both before another workload reuses the volume.
- [ ] **Hosted memory stores.** Anthropic hosts the stores and their version history even though the sandboxes were yours. The files on your disks were only working copies, so wiping the disks deals with the copies and not with the stores.